**The worker's role in self-hosted Managed Agents memory**

The worker is the process you run for a self-hosted environment in Claude Managed Agents, a beta feature on the Claude API. When a session has memory stores attached, the worker materializes them. It downloads each store into the sandbox, and it syncs the changes that the agent makes back to the store. On a cloud environment, Anthropic's infrastructure does this job. Attaching a store works the same in both cases; who materializes it is the difference.